A platform architect at an insurance firm has a rule against building on proposals that are still being debated. For months his team has copied workflow instruction files onto each agent by hand, waiting for a settled, standard way to serve them over the Model Context Protocol (MCP).

The proposal he was waiting on has been settled. SEP-2640, the MCP Skills Extension proposal, has the status Final, and it was merged on September 13, 2026. It covers agent skills, meaning rich, structured instructions for agent workflows. The resulting official Skills extension has the identifier `io.modelcontextprotocol/skills`, and the Skills Over MCP Working Group maintains it in the modelcontextprotocol/ext-skills repository on GitHub. In his architecture review he can cite SEP-2640 as Final, with its September 13, 2026 merge date.